**I'm new to this codebase. Which modules in the Contract Reasoning server handle quote checking, pulling text out of files, and running the job?**

Three modules divide that work in the server, which lives under `servers/documents/` in Anthropic's experimental Claude for Healthcare plugin. `citations.mjs` implements citation verification, and the skill's README calls it "the verification guarantee." `ingest.mjs` handles text extraction from the contract files. `engine.mjs` contains the run machinery.

`ingest.mjs` also matters for security, since it is the one module where filesystem paths enter the system. They arrive only through the two tools that take a directory, `corpus_register` and `corpus_prepare`.